On the monitoring dashboard of a crossword-clue generator, every failed attempt to pick up a cut-off answer from `claude-sonnet-5-5` lands in one bucket labeled "400". The developer wants to split that bucket, and also wonders whether some failures are hidden because the API quietly began the answer again.

The app uses Resumable Messages, a beta feature (header `resumption-2026-10-08`) that continues an unfinished turn with a resumption token. Nothing is restarted: a turn that the Claude API can't resume comes back as an error. These errors are 400 `invalid_request_error` responses, and the field to group by is `error.details.error_code`. It holds one of four values:

- `resumption_request_changed`
- `resumption_token_invalid`
- `resumption_token_unusable`
- `resumption_token_required`

Each value has its own cause and fix, so the dashboard can have four buckets and the handler four branches.